**Q: If a federation rule reports `token_lifetime_seconds` of 3600, every token it mints lasts an hour, doesn't it?**

Not always. In the `anthropic_federation_rules` data source of the Anthropic Terraform provider, `token_lifetime_seconds` is the lifetime in seconds of access tokens minted via the rule, but a cap applies. Minted tokens are capped at `max(60, min(this value, 2 × remaining assertion validity))` seconds.

The remaining validity of the assertion presented in the exchange can therefore shorten the token's life. With a value of 3600 and an assertion that has 300 seconds left, the cap is `max(60, min(3600, 600))`, or 600 seconds. With only 20 seconds left, twice the validity is 40, and the outer `max` lifts the cap to 60 seconds.